The user profile event group in organization webhooks (beta on the Claude API) contains two types, `user_profile.enforcement_action_opened` and `user_profile.enforcement_action_resolved`. They describe Anthropic restricting or banning one of your user profiles and that restriction or ban ending. Their delivery isn't live, so Anthropic doesn't send either type. Two things are still possible: you can register a webhook endpoint for these event types, and you can write your handler against the documented event format.